NetSuite Inventory Availability Lookup, Inventory movement insights and Inventory Exceptions Review are among the Inventory and Operations items covered by the NetSuite SuiteSkills plugin, which is listed in the Claude marketplace. Transaction Inventory Impact and Fulfillment performance insights fall in the same area. The skill that the plugin uses for all of this work is `netsuite-suiteskills-operations`.